An account manager at a software reseller asks his developer, Olu, for a Zoom booking link that works only once. Olu searches the group of schedule calls and cannot find it there.

The operation lives under its own tag, scheduling links, even though its path begins with `/scheduler/schedules`. The Scheduler reference in the Zoom plugin, a partner-built Claude plugin in anthropics/knowledge-work-plugins, lists it with the summary "Single use link". The same reference lists one more creation call, "Create shares", as the only operation under the shares tag:

```
POST /scheduler/schedules/single_use_link   single_use_link
POST /scheduler/shares                      create_shares
```

Both are POST requests in the Zoom Scheduler API, made against the base URL `https://api.zoom.us/v2`. Since scopes are defined per operation, Olu should check each operation's API Hub page for the exact scope names before building.